Older Claude models do not stay available forever: when safer, more capable models are released, Anthropic retires earlier ones on a regular basis. A developer using Claude Platform on AWS who wants to know whether a model is deprecated, and what to move to, can find every API deprecation and the suggested replacements on Anthropic's Model deprecations page.